**Q: Am I right that a PIA from the claude-for-legal plugin might not hold up if the affected users fall under a jurisdiction we didn't configure?**

You are right, and the skill says so itself. The `pia-generation` skill in the privacy-legal plugin (anthropics/claude-for-legal) assumes the jurisdictional scope specified in your configuration when it drafts a Privacy Impact Assessment (PIA). It warns that privacy rules, assessment triggers and lawful bases vary materially by jurisdiction, contrasting GDPR, state consumer privacy laws and sectoral regimes. If the processing activity, the controller or the affected data subjects fall under a different jurisdiction, the skill cautions that its analysis may not apply as written. Any one of those three is enough to raise the concern.